# Code review: parallel drafts with Claude prompt caching (Python SDK)

The job sends one identical prompt to Claude Opus 5.6 eight times to collect alternative drafts. It uses automatic caching, in which a top-level `cache_control` field places the cache breakpoint (the end of the cached prefix) on the last cacheable block. The submitted version started all eight calls at once. The revised version follows.

```python
import anthropic
from concurrent.futures import ThreadPoolExecutor

client = anthropic.Anthropic()

def draft(style_guide):
    response = client.messages.create(
        model="claude-opus-5-6",
        max_tokens=1024,
        cache_control={"type": "ephemeral"},
        system=style_guide,
        messages=[{"role": "user", "content": "Draft the product announcement."}],
    )
    print(response.usage.model_dump_json())
    return response

def eight_drafts(style_guide):
    first = draft(style_guide)
    with ThreadPoolExecutor() as pool:
        rest = list(pool.map(draft, [style_guide] * 7))
    return [first] + rest
```

**Ordering.** A cache entry exists for other requests only after the first response starts. Running one call alone and then the other seven gives those seven an entry to hit.

**Timing.** Without the 1-hour duration, the entry has a lifetime of 5 minutes, so the remaining calls should follow promptly. Keep `"type": "ephemeral"`, since the API supports no other cache type.

**Verification.** Keep the usage printout. If the prompt is shorter than 512 tokens, the minimum for Claude Opus 5.6, the call still succeeds with no error and nothing is cached. The evidence would be `cache_creation_input_tokens` and `cache_read_input_tokens` both equal to 0.

**Breakpoint count.** The author worried that moving to several explicit `cache_control` markers on individual blocks later would add fees. It would not. Billing covers cache writes, cache reads and uncached input tokens, and markers only determine which sections can be cached separately.